Five tools prefixed `earn_get_` are listed for reading OKX earn data in Claude. Two are named for lending (`earn_get_lending_history`, `earn_get_lending_rate_history`), and the others are `earn_get_savings_balance`, `earn_get_fixed_order_list` and `earn_get_flash_earn_projects`. Alongside them sits a separate tool called `event_browse`. These tools are part of OKX-Global-ATK-Simple, a read-only OKX connector in the Claude marketplace.